**OAuth sign-in setup and Tunnel OAuth configuration**

Setting up OAuth sign-in through the tunnel and setting the Tunnel OAuth configuration are two procedures that replace the standard connector steps for a Claude Enterprise MCP tunnel. They matter when the MCP server's OAuth authorization server is inside your network or its source-IP allowlist blocks Anthropic. OAuth sign-in setup applies when that authorization server has no route on the tunnel. The Tunnel OAuth configuration applies when it has a route but no split metadata.